"Why was the write refused?" A developer of a film-subtitling tool told her agent to park timing files in `/mnt/memory/tmp/`. The file tool declined, the agent used a shell command instead, and the next session found no trace of the files among its memories.

In a self-hosted sandbox on Claude Managed Agents (beta), only the directories of attached memory stores sync. Other paths under `/mnt/memory/` are not scratch space. The worker's file tools refuse to write to them, and whatever a shell command puts there is never synced to any store.

The remedy depends on the file. Anything that should persist belongs inside a store's own directory, its `mount_path`, which the session's system prompt describes to the agent. Throwaway timing files belong in the working directory, where the same file tools operate.